Next week a retailer's marketing department gets access to Cowork, one of Claude's agentic surfaces, where Claude takes many steps on its own and tends to consume more per task than a chat exchange. The Claude Enterprise administrator, Dev, has been checking spend once a month and worries that this is too slow to notice a jump.

Monthly is the recommended starting point, but the review should tighten to weekly or biweekly while the picture is still forming. Typical triggers are the first months of a rollout, a new surface or group coming online, and a budget that has no headroom. The Cowork launch qualifies. Dev schedules a weekly pass over the analytics dashboard, watching top consumers and where usage is climbing. The tighter rhythm is temporary: when the need for changes begins to plateau, he stretches the interval back out.